While cleaning up an internal IT helpdesk agent, an engineer finds a long list of opt-in headers attached to every Claude API request. They were added back when the agent's tools were experimental, and nobody remembers which are still needed.

These are beta headers, and several are no longer required. Since February 17, 2026, the following Claude API features work without one:

- web search tool
- programmatic tool calling
- code execution tool
- web fetch tool
- tool search tool
- tool use examples
- memory tool

Fine-grained tool streaming dropped its requirement slightly earlier. Since February 5, 2026, it has needed no beta header on any model or platform.

The engineer can remove the headers that were added for these eight features. Headers for anything outside this list should be checked separately, since these two changes cover only the features named.